For founders in the AI era, the limiting factor has moved from the ability to build to the choice of what to build. Anthropic puts it this way: "The bottlenecks are no longer what you can build, but what you choose to build." The line closes the argument of "Same job, new rules," a chapter in Anthropic's Founder's Playbook on building an AI-native startup.